**Event names for incoming chat, transcription and translation in Zoom Client View?**

The Zoom Meeting SDK Web Client View, the full-page meeting interface built on the `ZoomMtg` global object, has three chat and communication events, one per kind of message. Chat messages arrive through `onReceiveChatMsg`, transcription through `onReceiveTranscriptionMsg` and translation through `onReceiveTranslateMsg`. Note that the last name uses "Translate" rather than "Translation". You subscribe to each separately with `ZoomMtg.inMeetingServiceListener`, passing the event name and a callback:

```javascript
ZoomMtg.inMeetingServiceListener('onReceiveChatMsg', (data) => {
  console.log('Chat message:', data);
});

ZoomMtg.inMeetingServiceListener('onReceiveTranscriptionMsg', (data) => {
  console.log('Transcription:', data);
});

ZoomMtg.inMeetingServiceListener('onReceiveTranslateMsg', (data) => {
  console.log('Translation:', data);
});
```